Q1 2026 was the strongest quarter to date for Claude API integrations on one no-code platform, after an upward trend over the prior year. Its builders were shipping chatbots, content generation tools and document analysis workflows powered by Claude, while agency partners were producing templates and plugins on Claude for other users to deploy. These reports come from Anthropic's customer case study on Bubble.